**Choosing groups and timing for a new Claude product**

Access to a new Claude product in a Claude Enterprise deployment follows the work that people do each day. The administrator looks across the organization's groups, picks out those whose routine tasks call for the product, and then decides the rollout phase in which each should get it. This is the same access decision made earlier in the deployment, run once more for the new arrival, and it goes by the short question "Who gets it?".